A legal operations manager files dozens of AI reviews and needs to tell at a glance who wrote each one, who owns the system, and whether the document is final.

The top of the default AI impact assessment template answers this. The template belongs to the aia-generation skill in the ai-governance-legal plugin (repository anthropics/claude-for-legal) and applies when no house format was captured. It begins with a work-product header that differs by the user's role, as set in the plugin config. Below the title come these fields:

```markdown
**Prepared by:** [name] | **Date:** [date] | **Status:** DRAFT / APPROVED
**System owner:** [name] | **AI governance reviewer:** [name]
**Governance tier:** [Standard / Elevated / High]
**Track:** [Fast track / Full assessment]
```

The status line shows her whether a document is still a draft or has been approved, and the track shows whether it got a fast or full review.